**Finding out who is speaking in a Zoom Video SDK web session**

To identify the person speaking, the Session Join Pattern in the Zoom plugin for Claude takes `payload[0].userId` from an array payload, guarded by a length check so that an empty array is skipped. That array arrives with the web Zoom Video SDK's `active-speaker` event. Audio changes are followed by a separate listener that logs `payload.action` and `payload.type`, and the event behind it is named `current-audio-change`.

```javascript
client.on('active-speaker', (payload) => {
  if (payload.length > 0) {
    console.log('Active speaker:', payload[0].userId);
  }
});
```